A provisioning runbook at a company selling a Claude-powered fleet routing tool configures every new organization right away: encryption key, review settings, safeguards. This time the organization is still waiting to inherit a no-retention policy.

The runbook has to pause. When Legacy zero data retention (Legacy ZDR) is being copied to a new internal organization (the one for staff use of Claude), three actions there stop the copy: setting up Enterprise Frontier Safeguards (EFS, in beta), setting up a customer-managed key, and turning off Anthropic Human Review.

A check belongs in front of those steps. Switch to the internal organization in the Claude Console, reload the Data retention page (https://platform.claude.com/data-controls/retention), and read **Policy for new workspaces**. While it shows **Anthropic managed**, keep waiting; **Legacy ZDR** appearing in its place means that the policy is on. If it doesn't turn on, ask the Anthropic account team.